**Tracing where a new plugin catalog came from**

Priya runs internal tooling at a logistics company. One morning she finds an organization-wide collection of plugins that she doesn't remember setting up, and asking around in chat gets her nowhere.

Anthropic's Compliance API can help. Its activity feed, `GET /v1/compliance/activities`, logs a `marketplace_created` activity whenever an admin creates an organization marketplace. She narrows the feed to that type:

```
GET /v1/compliance/activities?activity_types[]=marketplace_created
```

Each matching item in the response's `data` array has an `actor` and a `marketplace_id`, which is the marketplace's tagged ID. It may also hold a `created_at` value, an `attestations` array and a `default_installation_preference`. Those last fields are optional, so Priya's script should cope when they are missing. Because a page may contain fewer than `limit` items while `has_more` is still `true`, she keeps paging until `has_more` turns `false`.